Priya is a mobile developer who has been asked to add Zoom Virtual Agent to her company's iPhone app, and she wants to know which official pages to read first. The partner-built Zoom plugin in Anthropic's knowledge-work-plugins GitHub repository answers this in the iOS reference map of its Virtual Agent skill. The plugin is meant to route people into the right Zoom references without reading the whole doc tree, and the map lists four core Zoom developer docs:

- Get started: https://developers.zoom.us/docs/virtual-agent/ios/get-started/
- Integration scenarios: https://developers.zoom.us/docs/virtual-agent/ios/integration-scenarios/
- JavaScript events: https://developers.zoom.us/docs/virtual-agent/ios/javascript-events/
- Resources: https://developers.zoom.us/docs/virtual-agent/ios/resources/

All four sit under the same `developers.zoom.us/docs/virtual-agent/ios/` path, so Priya can bookmark them together and begin with the get started page.